**Q: SSH clone of a Claude Code plugin marketplace keeps failing with `SSH authentication failed`. Repo URL is correct. How do I test my SSH setup?**

Run this in your terminal, with your git host filled in:

```shell
ssh -T git@<host>
```

Claude Code runs SSH in batch mode and turns off git's prompts when cloning a marketplace, so two conditions have to hold. The command must succeed without prompting for a passphrase, and the host must already be in your `known_hosts` file. If the test works only after you type a passphrase, it hasn't passed.

Once the check succeeds with no prompt, run the marketplace add or update in Claude Code again.